An agency builds marketing chatbots and gives each project its own Claude workspace. Its admin dashboard is written in PHP and its provisioning tool in TypeScript, and both need to reach per-workspace throughput caps.

The workspace side of the Rate Limits API covers this. The API is part of the Claude Admin API, can read, set and clear a workspace's rate limits, and requires Admin API credentials. In the Anthropic SDKs, the workspace accessor sits under the organization's workspaces:

| SDK language | Workspace-level accessor |
|---|---|
| TypeScript | `client.organization.workspaces.rateLimits` |
| C#, Go | `client.Organization.Workspaces.RateLimits` |
| Java | `client.organization().workspaces().rateLimits()` |
| PHP | `$client->organization->workspaces->rateLimits` |
| Rust | `client.organization().workspaces().rate_limits()` |

The dashboard goes through `$client->organization->workspaces->rateLimits`, and the provisioning tool goes through `client.organization.workspaces.rateLimits`.